**Interview question: summarize a live conversation without pausing it**

*Prompt.* A trip-planning assistant built on Claude has long sessions and must shorten its history from time to time. Users should never see a pause for this. Which Claude Platform feature fits, and what does the history look like afterwards?

*Strong answer.* The candidate names background compaction, or async compaction, and contrasts it with the regular compaction loop, in which the application waits for the summary before it goes on. In the background pattern the on-demand compaction request runs alongside the session. The user's turns keep going out with the full history, and the compaction block, which holds the summary, is swapped in when it arrives.

*Follow-up: "The request held messages 1 to 5, and 6 to 8 arrived while it ran. What is the history after the swap?"* The correct reply is the block, then 6, 7 and 8. A candidate who says "just the block" is describing the regular loop, which replaces the whole history. Applied here, that would discard three messages the summary never covered.

*Follow-up: "Where can this run, and how is it switched on?"* The feature is in beta and is enabled with `compact-2026-09-04`. It is available in beta on the Claude API, Claude Platform on AWS, Amazon Bedrock, Amazon Bedrock `bedrock-runtime`, Microsoft Foundry and Claude Models on Google Cloud (Google managed). Give extra credit for the `bedrock-runtime` detail: there, calls go through the InvokeModel API and the beta is placed in the request body.